**Code review: an agent loop that undermines Claude API prompt caching**

The pull request changes an agent running on Claude Opus 5.5. For each request it now (a) rebuilds the tool list in whatever order plugins load, (b) injects a reminder that is deleted on the next request, (c) picks an `effort` value per request, and (d) sets `tool_choice` per request.

**(a) Tool order: blocking.** Reordering tool definitions invalidates the tools, system and messages caches, exactly as adding or removing a tool does. Only a model switch is equally destructive on every model. Make the order deterministic.

**(b) Reminder: blocking.** Deleting text that an earlier request sent changes the prefix, and caching matches on the prefix. Append the reminder as a text block after the `tool_result` blocks in the user message, and leave earlier copies in the history permanently.

**(c) Effort: change requested.** Any `effort` or `thinking` change drops the messages cache, and models that render the thinking configuration before tools and system drop those caches too. Pin the setting per route. If it has to move mid-conversation, Claude Opus 5.5 supports a cache-preserving form behind the beta `mid-conversation-output-config-2026-07-01`. Place this message in `messages[]` after the cached prefix, where `...` is the new value:

```
{"role": "system", "content": [], "output_config": {"effort": ...}}
```

**(d) `tool_choice`: approved.** Varying it invalidates the messages cache alone, so cached tools and system content remain readable.

**Before merging,** diff the JSON bodies of consecutive requests. Review caught the plugin ordering, but it will not reliably reveal a library that reorders keys, nondeterministic serialization, or a value that shifts only between requests. A payload diff exposes those.